**How to change the encryption key behind a Claude Platform workspace**

Changing keys can mean two different jobs for a workspace that uses a customer-managed key (CMEK), the key you hold in AWS KMS, Google Cloud KMS, or Azure Key Vault and that Anthropic encrypts your data with. CMEK is reached through Enterprise Frontier Safeguards (beta), Enterprise Data Controls, or your Anthropic account team.

**If you want fresh key material in the same key**

Rotate the material within that key. The Claude Console needs no change.

**If you want a different key**

An attached key can't be detached or swapped, because attachment is permanent. On Claude Platform the route to a different key is a new workspace.

1. Create the new key in your key management service and register it with Anthropic.
2. Create a new workspace.
3. As an Organization Admin, open the Data retention page in the Claude Console, select the new workspace, choose the key under **Encryption key**, and save. Do this before the workspace serves traffic, since a key can take up to a day to take effect on one that already does.
4. Move your traffic to the new workspace.

**Before touching the old key**

Confirm that nothing still calls the old workspace. Once a key has taken effect, revoking or disabling it makes requests to its workspace fail, yet they can keep succeeding for up to an hour first. A quiet few minutes after disabling therefore proves little.

Consider the old workspace's data as well. When the old key stops working, Anthropic can't decrypt what it protects unless you re-enable the key or restore Anthropic's access. Deleting the key is the one step here that you can't reverse.